**If I pick a different label than `my-tools` for my MCP server in Claude Managed Agents, where else does it need to change?**

In one more spot. An agent gets MCP tools from a pair of entries passed to `client.beta.agents.create` in the Python SDK, and the name is what ties them together: `name` in the `mcp_servers` entry and `mcp_server_name` in the `mcp_toolset` entry under `tools`.

```python
agent = client.beta.agents.create(
    name="MCP Agent",
    model="claude-opus-5-6",
    mcp_servers=[
        {"type": "url", "name": "my-tools", "url": "https://my-mcp-server.example.com/sse"},
    ],
    tools=[
        {"type": "mcp_toolset", "mcp_server_name": "my-tools"},
    ],
)
```

Replace both occurrences of `"my-tools"` with the same new string. The URL appears only in the server declaration, and any credentials for it go in a vault.